Large repositories that change frequently cost more to scan than small, quiet ones, because scans are charged for the tokens they use, at direct cost and with no platform fee on top. An organization should therefore choose spend limits that reflect the usage it expects. If its Enterprise plan comes with Standard and Premium seats, enabling usage credits is the first billing step. This pricing applies to Claude Security, the beta scanner for Claude Enterprise, which can also receive its own dedicated spend limit after it has been turned on.